**Q: A colleague told me Anthropic's cookbook repo has a whole folder on LlamaIndex, about half a dozen notebooks. Is that right?**

Your colleague is right. The Claude Cookbooks repository, anthropics/claude-cookbooks, has a folder named `third_party/LlamaIndex`, and its README is titled "LlamaIndex <> Claude Cookbooks". It lists six cookbooks for building LLM applications using Anthropic and LlamaIndex, a data framework for LLM-based applications that benefit from context augmentation. The six cover basic RAG (`Basic_RAG_With_LlamaIndex.ipynb`), a router query engine (`Router_Query_Engine.ipynb`), a sub-question query engine (`SubQuestion_Query_Engine`), a ReAct agent (`ReAct_Agent.ipynb`), multi-document agents (`Multi_Document_Agents.ipynb`) and multi-modal applications (`Multi_Modal.ipynb`).